Amara runs support tooling at a software company. She needs the buckets that belong to one particular user profile, plus any bucket tied to no profile. Her first attempt passed an empty list and returned nothing.

The filter is `user_profile_ids` on the `anthropic_beta_external_storages` data source in the Anthropic Terraform provider (public beta). It returns only External Storage bound to one of the listed user profile IDs, which look like `uprof_...`. An empty list matches nothing, which explains her result. An empty entry inside the list is different: it matches storage bound to no user profile.

```hcl
data "anthropic_beta_external_storages" "scoped" {
  user_profile_ids = ["uprof_...", ""]
}
```

The list can hold at most 10 entries, and repeats count toward that limit, so an ID listed twice uses two of the ten.